The Patlytics connector, available through the Claude marketplace, does not stop at patents: it also includes a non-patent literature search, which lets a user search the scientific literature from the assistant. That search runs via OpenAlex. It is one of the five read-only tools in the connector, alongside semantic patent search, patent lookup and two listing tools.